**Post-incident notes: the game-assets repository**

*Background.* A studio pointed agents on its self-hosted Claude Managed Agents server at a repository full of large binary assets. Three problems surfaced in the first week, all with default Git limits in place.

*Problem one: the remote and the assets.* The project used an SSH remote and stored textures in Git LFS. The server supports neither. It also refuses redirects, so a saved URL from before the repository was renamed didn't work. The team switched to the current URL and confirmed that its Git host accepts a token through HTTP Basic authentication, with `x-access-token` as the username and the token as the password.

*Problem two: `403` partway through a long session.* The session had used up `git.max_session_transfer_bytes`, which totals one session's uploads and downloads on one server and defaults to `8589934592` (8 GiB). At that limit the server answers the session's next Git requests with a `403`. The failure seemed to vanish later because the count restarts at zero every time a sandbox picks up the session.

*Problem three: a 3 GiB push.* A separate setting, `git.max_push_bytes`, bounds a single push at `2147483648` (2 GiB) by default.

*Changes made.*

```yaml
git:
  max_session_transfer_bytes: 0
  max_push_bytes: 4294967296
  max_concurrent_transfers: 16
```

A value of `0` removes the session limit; any other value must be at least `1048576`, which is also the minimum for `git.max_push_bytes`. With larger transfers permitted, the team chose to halve `git.max_concurrent_transfers`, the most Git requests that one server carries at once. Its default is `32` and its minimum is `1`.